To check her photo-book printing service's coding agent against Anthropic's per-attempt figures, a developer needs to tally its Claude spending in the same way. Her first draft gave every input token one flat rate.

Anthropic's internal agentic-coding benchmark priced attempts as a customer's organization is metered, at list prices, from the runs' own usage records. Prompt caching, which reuses repeated context across requests, shapes the math:

- Each agent-loop request's prior prompt is billed as a cache read.
- That request's new tokens are billed as a 5-minute cache write.
- Each call to an advisor, a second model consulted by the working model, uses no cache and is billed from its recorded tokens.

She splits her usage into those three groups and applies each model's own list prices, since the price of a cache read differs by model. The resulting totals are per attempt, whether or not the attempt passed.